# How to review and decide a connector request with the Anthropic Rust SDK

These steps use beta methods under `client.beta().organization()` in the Anthropic Rust SDK. A single connector request is identified in URLs by `directory_connector_id`.

1. **Find the request.** Call `connector_requests().list(ConnectorRequestListParams)`, which reads `GET /v1/organizations/connector_requests` and gives a `Page<BetaConnectorRequest>`. For one request, `retrieve(ConnectorRequestRetrieveParams)` reads `GET /v1/organizations/connector_requests/{directory_connector_id}` and gives a `BetaConnectorRequest`.
2. **See who asked.** Call `connector_requests().requesters().list(RequesterListParams)`. It reads `GET /v1/organizations/connector_requests/{directory_connector_id}/requesters` and gives `Page<BetaConnectorRequestRequester>`.
3. **Decide.** `approve(ConnectorRequestApproveParams)` posts to `/v1/organizations/connector_requests/{directory_connector_id}/approve`, and `deny(ConnectorRequestDenyParams)` posts to `/v1/organizations/connector_requests/{directory_connector_id}/deny`. Either one gives back a `BetaConnectorRequest`.
4. **Manage a block if you want one.** Connector request blocks are a separate group, `connector_request_blocks()`, keyed by the same placeholder at `/v1/organizations/connector_request_blocks/{directory_connector_id}`. On that path, `set(ConnectorRequestBlockSetParams)` uses `POST` and `retrieve(ConnectorRequestBlockRetrieveParams)` uses `GET`, both giving `BetaConnectorRequestBlock`. `delete(ConnectorRequestBlockDeleteParams)` uses `DELETE` and gives `BetaDeletedConnectorRequestBlock`. To view the collection, `list(ConnectorRequestBlockListParams)` reads `GET /v1/organizations/connector_request_blocks` and gives `Page<BetaConnectorRequestBlock>`.

The snippet below covers steps 2 and 3, assuming the params values are already built.

```rust
// requester_params: RequesterListParams
let requesters = client
    .beta()
    .organization()
    .connector_requests()
    .requesters()
    .list(requester_params)
    .await;

// approve_params: ConnectorRequestApproveParams
let decided = client
    .beta()
    .organization()
    .connector_requests()
    .approve(approve_params)
    .await;
```